# The SEP Review Queue in MCP's Release Cycle

Changes to the Model Context Protocol (MCP) go through proposals called SEPs. SEP-3398, "Release Cycle Updates," is a Process proposal created on 2026-09-17 and accepted on 2026-10-14. It makes release managers, the primary and secondary Maintainers who coordinate each release cycle, responsible for a public SEP review queue at https://voting.modelcontextprotocol.io/p/seps.

Every entry in the queue holds the same information:

- a link to the proposal
- the sponsoring group and its representative
- the named maintainer sponsor, once one is assigned
- the requested review type
- the readiness date
- roadmap alignment
- the target review cycle

Two review types exist. A formal review leads to a recorded vote, and its entry must point to the canonical upstream SEP pull request. A pre-review is optional. A Working Group (WG) lead or a designated Core Maintainer (CM) requests it to talk through direction, dependencies, and major concerns before anyone invests in a complete proposal. Its entry may link to an initial proposal that has neither an upstream SEP number nor finished group approval. The result is guidance only: the proposal is not accepted, and no release scope is set aside for it.

Release managers draw each meeting agenda from the queue in a fixed order. Ready formal reviews go ahead of pre-reviews. Inside either category, proposals aligned with the roadmap lead, and the oldest readiness date comes first after that. When the managers depart from this order, they record the reason in the queue. Being listed promises nothing further, since a place in the queue guarantees neither review time nor inclusion in a release.